**Confirming a token was minted for this server**

An MCP server has to make sure every access token was meant for it and not for some other service, as the MCP authorization spec requires. Any audience-binding mechanism that the token format supports is acceptable if it proves this. With Claude connectors, one route has the authorization server use Claude's `resource` value, the canonical MCP server URL, as the token audience. The MCP server should then accept the canonical URL in its `aud` check and avoid strict byte-for-byte comparison with the user's typed URL.